**Q: I have ongoing work that I come back to every few days, and I'd rather not re-explain it each time. What should I use as the working location in Claude Cowork?**

A Project fits that need. The working location is where Claude Cowork reads context from and saves finished work to, and it can be either a folder on your computer (in the desktop app) or a Project. A Project keeps its own files, instructions, and memory across sessions, so they are still there when you return. Create one from **Projects** in the sidebar, and pick your working location by selecting **Work in a folder** in the chat bar.